**Claude Agent SDK: the bundled Claude Code binary**

The Claude Agent SDK, in both its TypeScript and Python versions, bundles a native Claude Code binary. As a result, most installs need no separate Claude Code install. There are exceptions that end up with no bundled binary: a pip install that gets the Python SDK's source distribution instead of a platform wheel, and an npm install of the TypeScript SDK that skips optional dependencies.